**Worked Example: Reading the Claude Enterprise Price on the Mercado Libre Page**

Anthropic's Mercado Libre case study page lists the Claude Enterprise plan, which offers security, compliance and admin controls. Its terms as shown there are these: US$20 plus tax per seat per month, billed annually, with a required annual commitment and a minimum of 20 seats.

The smallest seat cost follows from those terms:

- 20 seats × US$20 = US$400 per month
- US$400 × 12 months = US$4,800 per year, before tax

That total covers seats only. Usage is charged separately, as you go, at API rates, based on what the team uses. Usage limits apply, and both price and plans are subject to change at Anthropic's discretion. The calculation shows the listed minimum; it does not describe what Mercado Libre pays.

Mercado Libre's own use, as the case study reports it, was far larger than 20 people. More than 23,000 of its developers were using Claude Code, which the company had adopted as one of the earliest users in 2025. Outside engineering, Claude Cowork had reached more than 26,500 people in marketing, HR, legal, compliance, and the business and commercial teams after starting in finance, and 78% of them used it every week.

Maria Pia Garcia, the company's Strategic Transformation Director, said she would almost say it no longer used spreadsheets, because everything was automated and dashboards built on Claude were all over the place. She added that Mercado Libre was redesigning its core processes from scratch, AI-first.